Holding the bucket itself is what Enterprise Frontier Safeguards (EFS) directs a platform to do when its prompts need to stay away from a customer. A platform here is a business that serves customers with Claude. The alternative, a customer's own bucket, lets the customer's team read Safety Cases and Transcripts (readable copies of prompts and responses), which show part of the platform's text. A customer who holds the bucket and sends requests might also infer what the platform adds.